Where the work must run decides which of Claude Code's three scheduling options fits. For a job that has to continue after you close your laptop, pick a cloud scheduled task, the feature formerly named routines; it is in research preview and needs a Pro, Max, Ultra, Team, or Enterprise plan. Two options stay on your own machine. Work that needs local files suits Desktop scheduled tasks, and work scheduled inside a CLI session that you have open suits `/loop`.